**Q: Where in the Go client do I add an external key for my organization and view the existing ones?**

Look under `client.Organization.ExternalKeys` in the Anthropic Go SDK (anthropic-sdk-go). `New` creates an external key: it takes a context and an `anthropic.OrganizationExternalKeyNewParams` body, sends POST /v1/organizations/external_keys, and returns `*anthropic.ExternalKey`. `List` shows the existing keys: it takes a context and an `anthropic.OrganizationExternalKeyListParams` query, sends GET /v1/organizations/external_keys, and returns a paginated `*pagination.PageCursor[anthropic.ExternalKey]`. Both also return an error. External keys are a separate resource from the organization's API keys, which sit under `client.Organization.APIKeys`.

```go
// client is your SDK client
// body is an anthropic.OrganizationExternalKeyNewParams
key, err := client.Organization.ExternalKeys.New(ctx, body)

// query is an anthropic.OrganizationExternalKeyListParams
page, err := client.Organization.ExternalKeys.List(ctx, query)
```